**A 40-turn chat is not more broken than a 10-turn chat**

Take two Claude API conversations that each suffered a single early history edit. The longer one accumulates more mismatch entries, because the stale `thinking` block fails the prefix check (is the earlier conversation unchanged?) anew each time it is replayed. Entries per request therefore only climbs with length. Report conversations with a first break, plus its turn. While `prefix_mismatch_behavior: "drop_block"` (beta `thinking-binding-controls-2026-08-01`) is active, also tally per session the responses carrying `prefix_binding_mismatch` in `input_transformations`.